**Q: A colleague says we're cleared to upgrade our old claude.ai MCP tunnel because he can open the Tunnels page. Is he right?**

The page alone doesn't prove it. Organizations that took part in the claude.ai research preview already have **Tunnels** in **Organization settings**, yet they still have to request access to Claude Enterprise MCP tunnels from their Anthropic account team before upgrading.

To learn whether your Model Context Protocol (MCP) tunnel dates from the research preview, open its page and look for any one of these signs:

- a **Beta** badge
- **Beta token**
- no **Connect tokens** section

If one matches, send the access request with your organization ID and read Anthropic's guidance on upgrading from research preview first.